Across forty repositories, Henrik wants Claude to follow one extra instruction, but only on certain models. Editing every CLAUDE.md file by hand is the plan he is trying to avoid.

The `PostModelSwitch` hook event in Claude Code is meant for this. It requires Claude Code v2.1.251 or later and runs after the session's model changes. Its purpose is to give Claude model-specific guidance, such as an organization-wide instruction that applies on particular models, without touching each CLAUDE.md. Claude Code takes the hook's plain-text stdout on exit 0, or `additionalContext` from JSON output, and delivers it to Claude with the next request after the switch.

One limit matters for Henrik: `PostModelSwitch` cannot block anything, since the model has already changed when it runs. To refuse a requested switch, he would need a `PreModelSwitch` hook, which runs beforehand.